Four new roles are needed before a bike-share maintenance app goes live on Claude Platform on AWS, and its developer has started writing each permission list by hand. AWS already provides five managed IAM policies for common access patterns on the platform:

- `AnthropicFullAccess` covers every action in the `aws-external-anthropic` namespace.
- `AnthropicReadOnlyAccess` covers reading.
- `AnthropicInferenceAccess` is the narrowest one sufficient for model calls.
- `AnthropicLimitedAccess` adds all Claude Managed Agents actions to inference.
- `AnthropicSelfHostedEnvironmentAccess` is the narrowest one sufficient for a self-hosted sandbox worker.

The developer attaches the matching policy to each role. Scope deserves a check first: all five apply to `Resource: "*"`, so none of them is tied to a single workspace. A role that should reach only one workspace needs a custom policy whose `Resource` is that workspace's ARN.